An error result, meaning a `user.custom_tool_result` event with `is_error` set to `true`, has a narrow effect when it ends a custom tool call early in a Claude Managed Agents session with async tools (beta). The script that made the call gets the error, and the agent's other scripts continue. One case calls for a different action: if the call still waits for the client's confirmation, the client denies the call instead of sending a result.